**Q: I'm about to turn on the egress gateway for self-hosted Claude Managed Agents. What changes on the server's network surface?**

The server opens a listener that is otherwise off. The egress gateway is an optional proxy between your sandboxes and the internet, and the server listens for it on a separate port, by default 8410 on every interface. The listener asks for the gateway's key.

Treat this port as sensitive. It speaks plain HTTP, and its answers carry stored credential values. The Docker Compose stack and the server Helm chart already allow only the gateway to reach it. If you run the server in any other way, you have to add that restriction yourself so that nothing but the gateway can connect to port 8410.